Task budget model counts depend on the platform. A task budget is an advisory token total for an agentic loop, available in beta through the Messages API with the `task-budgets-2026-03-13` header.

| Platform | Supported models |
| --- | --- |
| Claude API | 15 |
| Claude Models on Google Cloud (Anthropic managed) | 14 |
| Claude Models on Google Cloud (Google managed) | 14 |
| Microsoft Foundry (hosted on Anthropic) | 14 |
| Claude Platform on AWS | 11 |
| Microsoft Foundry (hosted on Azure) | 6 |

A model supported on one platform may be absent on another, so support is checked for the model and platform together.